**Q: My plan is one global "no reasoning" switch for every Claude model in our stack. Will that work?**

It won't cover all of them. The Messages API has an off switch for thinking, the reasoning that Claude does ahead of its answer. It is this value of the `thinking` field:

```
thinking: {"type": "disabled"}
```

The value turns thinking off only on models that accept it, and just a few models do. Check each model before you put the value in a shared setting. Managed Agents is outside its reach too, because thinking is always on there.

If the aim is cheaper or quicker routine requests, lowering effort, the control for how many tokens Claude spends on a response, is the better first step. Note also that changing the thinking type between requests makes cached messages miss.